`argument-hint` is a field in the frontmatter (the top-of-file settings block) of a Claude Code plugin slash command. It supplies hints about the command's arguments, and those hints are shown to the user. The example command in example-plugin, from the anthropics/claude-plugins-official repository, sets it like this:

```yaml
argument-hint: <required-arg> [optional-arg]
```

In this hint, angle brackets mark a required argument and square brackets mark an optional one.